To find out when weekly usage comes back, a Claude Team plan member opens Settings > Usage and reads the next reset time. That day and time don't move with the member's first message of the week or with the subscription's start date, because weekly limits follow a fixed schedule assigned to the account. Standard and Premium seats both work this way, and the member receives the whole weekly allowance each cycle.